**An administrator prompt that standard users cannot approve**

A standard user of Claude Desktop for Claude for Government on Windows may select an **Enable** button, get a request to run PowerShell as an administrator, and have no way to approve it. The cause is a device without the Virtual Machine Platform Windows feature. In that state, anyone with Cowork (the agentic workspace in Claude Desktop) or Advanced file analysis in Chat sees the button on a card titled **Additional setup needed**. Administrators should enable the feature on every device before rollout.